GovTribe covers state and local contracting in Claude with four tools: Search_State_And_Local_Contract_Opportunities, Search_State_And_Local_Contract_Awards, Search_State_And_Local_Contract_IDVs and Search_State_And_Local_Contract_Vehicles. Each name begins with Search_State_And_Local_Contract_, and the ending identifies the subject as opportunities, awards, IDVs or vehicles. The tools appear in GovTribe's Claude marketplace listing, which presents it as a way to search government procurement and spending data.